**Schema for inline MCP definitions in `mcpServers`**

An inline MCP server definition in a Claude Code subagent's `mcpServers` field follows the same schema as a server entry in `.mcp.json`. The definition is keyed by the server name, and four types are supported: `stdio`, `http`, `sse`, and `ws`. In this example, `playwright` is the key and `stdio` is the type:

```yaml
mcpServers:
  - playwright:
      type: stdio
      command: npx
      args: ["-y", "@playwright/mcp@latest"]
```